Agent Skills on Microsoft Foundry come with two conditions. They work only on deployments hosted on Anthropic, and the skill version download endpoint, `GET /v1/skills/{skill_id}/versions/{version}/content`, is not supported there. Within those limits, the feature, which extends Claude through organized folders of instructions, scripts, and resources, is stable on Foundry.